**What type comes back from `generate_tool_call_response()`? Dot access like `tool_response.content` isn't working for me.**

In the Anthropic Python SDK's beta tool runner, that method returns a plain dict of the form `{"role": "user", "content": [...]}`, so use keys. Confirm that the value isn't `None`, then check each block with `block.get("is_error")`:

```python
for message in runner:
    tool_response = None
    if message.stop_reason == "tool_use":
        tool_response = runner.generate_tool_call_response()

    if tool_response is not None:
        for block in tool_response["content"]:
            if block.get("is_error"):
                raise RuntimeError(f"Tool failed: {json.dumps(block['content'])}")

    print(message.content)
```

The check runs before the runner sends the results to Claude, and the `RuntimeError` ends the loop. Logging instead of raising lets the loop continue, with Claude handling the failure.